**Comparing clauses by input and outcome in the claude-cookbooks sample ad policy**

The content moderation example in Anthropic's claude-cookbooks repository includes a sample policy for ad creatives (the ad content that advertisers submit), attributed to the made-up Northwind Media Network. Its numbered clauses are grouped into five parts: restricted categories, claims and substantiation, creative quality, audience safety, and regional and channel requirements. Across those parts, clauses differ in what they examine and in what they order.

| Clause | What it depends on | Outcome |
|---|---|---|
| 2.1 | Words such as "best" or "miracle" in the creative | Flag for manual review |
| 2.2 | A competitor brand named or shown | Flag for legal review |
| 3.1 | Proportion of the image covered by text | High: rejected; medium: flagged with a recommendation to reduce |
| 4.1 | Minimum age unset in targeting metadata | Restricted categories rejected |
| 4.2 | Apparent minors depicted, plus ad category | Not permitted in alcohol, gambling, weight-loss, or cosmetics/skincare |
| 5.1 | Gambling creative running in New Jersey | Must display 1-800-GAMBLER |
| 5.3 | Financial-services ad from a self-serve account | Always flagged for manual review |

Rejecting and flagging are distinct results. Clause 2.1 chooses the flag over rejection for a stated reason: superlatives and absolutes need substantiation that can't be verified at review time.

The inputs also vary. Text, logos and depicted people belong to the creative, while age targeting, region, channel and account type belong to the campaign. Clause 4.1 handles absent data by assuming an ad with no minimum age reaches all ages, and the rejection applies regardless of creative content.

All of this is intentionally written as human prose, as a policy team would write it. A compiler has the job of turning every clause into one or more machine-checkable rules over the extraction schema (the available fields), and of stating explicitly when those fields can't express a clause.